**Writing a price like `$1.00` in a Claude Code skill**

Prose such as `$1.00` in a Claude Code `SKILL.md` body begins with `$1`, which is also the placeholder for the second argument. To keep the dollar sign literal, write `\$1.00`, with exactly one backslash touching the token. The same escape works before `$ARGUMENTS` and before a name declared in the `arguments` frontmatter. Two backslashes fail: `\\$1` keeps both and expands `$1` anyway. Before other dollar signs the backslash simply stays, and `${CLAUDE_*}` variables are substituted wherever they apply even with a backslash in front.